Store first, save the position last: that order governs paging through older records of the Claude Compliance API Activity Feed. Each round sends a request like this one, leaving out `after_id` when no cursor was saved:

```bash
curl --fail-with-body -sS -G \
  "https://api.anthropic.com/v1/compliance/activities" \
  -H "x-api-key: $ANTHROPIC_COMPLIANCE_ACCESS_KEY" \
  -H "anthropic-version: 2026-10-21" \
  --data-urlencode "limit=100" \
  --data-urlencode "after_id=$LAST_ID"
```

Write the response's `data` to storage, take `last_id` as the next cursor unless it is null, and repeat until `has_more` is `false`. Only then persist the final cursor. This sequence is the backfill loop.